**Planning ahead for a connect token replacement on a Compose-based MCP tunnel (Claude Enterprise): can I delete the old token from our secrets manager once I have the new one?**

No, keep it there until it's revoked. Confirm it's saved before you begin, since the **Store the new token** step overwrites `data/connect-token`. If the switch fails and you can't correct the cause immediately, you rerun that step's command from the deployment directory and enter the old token at the prompt:

```bash
(
  sudo -v && printf 'Connect token: ' && read -rs TOKEN; echo
  [ -n "$TOKEN" ] && printf %s "$TOKEN" |
    sudo install -m 0400 -o 65532 -g 65532 /dev/stdin data/connect-token &&
    sudo ls -l data/connect-token
)
```

That matters because the old tunnel client, still serving, reads the stored token if it restarts.